Querying Zoom through one endpoint instead of many REST paths does not mean that a query is counted once. Rate limits are applied per field, with every field treated as one REST-equivalent call. Results are paged with cursors. The endpoint sits outside `/v2/`, at this path:

```
/v3/graphql
```

These details describe Zoom's GraphQL API (beta), as documented by the `build-zoom-rest-api-app` skill of the Zoom plugin in the `anthropics/knowledge-work-plugins` repository.